**Our config layer types its proxy setting as `anthropic.ProxiesTypes`. I thought that was the official type for proxies. Is it still, in the Python SDK 1.x?**

Not anymore. `anthropic` 1.x removed both proxy re-exports, `anthropic.ProxiesTypes` and `ProxiesDict` from `anthropic._types`. You have two replacements: `httpx2.Proxy`, from the `httpx2` fork that the SDK now uses for HTTP, or a plain proxy URL string.

The string form needs no special type:

```python
from anthropic import Anthropic, DefaultHttpxClient

client = Anthropic(
    http_client=DefaultHttpxClient(proxy="http://proxy.example"),
)
```

`DefaultHttpxClient` is unchanged in 1.x and already built on `httpx2`. In your config layer, annotate the setting as `str` if it holds a URL, or as `httpx2.Proxy` if it holds a proxy object.